`SOURCES` is the list in `fetch-reference.js` to which a new reference source is appended in the fraud-detection skill of Anthropic's healthcare repository. An entry has `name`, `url`/`title`, `out`, `note` and an ingest spec of this shape:

```
ingest:{table, glob, opts?, select?}
```

A file with a clean header needs only `{table, glob}`. For a messy header, REFERENCE-DATA.md prefers a `preprocess` hook that emits a clean CSV over piling on `read_csv` options.